**In-app Google sign-in for Claude Code**

In-app Google sign-in appears on the Enterprise Admin Console's **Connection** page as **Vertex AI** with **Interactive sign-in**. It requires Claude Code 2.1.340 or later, and on earlier versions each developer needs their own Google Cloud credentials instead. Every developer signs in with a Google account that has access to the organization's project. The terminal must reach `oauth2.googleapis.com`, and the browser must reach `accounts.google.com`. No further registration is needed, because Claude Code uses the OAuth client that was created for Claude Desktop.